After months of unanswered phone calls to a vendor, a manufacturer's litigation counsel is ready to escalate. He still has to settle timing, how the letter travels and who receives copies.

The last three core questions of the demand-intake skill, in the litigation-legal plugin of Anthropic's claude-for-legal repository, cover this. Deadlines asks for the external deadline driving the demand (statute of limitations, ongoing harm window, business event) and the recipient's compliance deadline, taken from the response window set in the earlier posture step.

Prior outreach asks whether the issue was raised informally, whether there was any response and why escalation is happening now.

Distribution asks for the delivery method, which has no practice-level default, and uses the signer from the posture step. Copies cover internal stakeholders, counsel and the insurance carrier if tendering pre-demand under the practice-level tender-timing rule.